triage-nda, the NDA pre-screening skill in Anthropic's legal plugin (knowledge-work-plugins repository), sets a light routing for agreements it rates YELLOW, the class meaning counsel review is needed. Claude is told to flag the specific issues found in the non-disclosure agreement so that counsel can review them. The skill notes that counsel can likely resolve these issues with minor redlines in a single review pass.